**Q: In what order does month-end-prep look for receipts on a Xero ledger? And what about things I paid directly from the bank?**

The document comes first, then the folder. Before the receipts-folder scan in Step 5, the month-end-prep skill in Anthropic's Small Business plugin reads `has_attachments` on each Xero expense document above the attention threshold. When `has_attachments = true`, the expense is marked "receipt on file (Xero)". When it is `false`, the skill falls back to the folder scan and then to asking the owner. A payment made straight from the bank feed with no bill behind it, called a spend-money transaction, has no document to attach to. The skill treats it like a QuickBooks expense with no attachment.